`print(text, end="", flush=True)` is the line that writes each piece of a streamed Claude API reply to the terminal in the Anthropic Python SDK's basic pattern. It sits in a loop over `stream.text_stream`, which supplies the text as it is generated, and that loop sits inside the `with` block of `client.messages.stream()`:

```python
with client.messages.stream(
    model="claude-opus-5-6",
    max_tokens=64000,
    messages=[{"role": "user", "content": "Tell me about comets"}]
) as stream:
    for text in stream.text_stream:
        print(text, end="", flush=True)
```

Here `client` is a synchronous SDK client and the model is Claude Opus 5.6.